To spread what people learn about AI workflows beyond one all-hands talk or one team's Slack channel, the lessons have to be written down. A written account scales in two ways, according to Andy Fang: people across the whole company can see it, and agents can pick it up and learn from it. He called these accounts written artifacts and said DoorDash, which he co-founded, emphasizes producing them. Fang also admitted to Boris Cherny on Office Hours that uniform enforcement is hard at the company's size.